**Q: Total beginner here. I added DBHub to Claude Code under the name `db`. How do I know it actually worked, and do I have to write SQL now?**

Type `/mcp` at the Claude Code prompt to see your MCP (Model Context Protocol) servers, then find the `db` row. A checkmark on that row confirms that the DBHub server starts.

SQL isn't required, because you can query the database in natural language. Prompts like these work:

```text
What's our total revenue this month?
```

```text
Show me the schema for the orders table
```

```text
Find customers who haven't made a purchase in 90 days
```

Make sure the connection string you passed in `--dsn` uses a read-only database user, so the queries Claude runs can't modify data.